A museum's IT contractor, Ingrid, inherits three tool servers for the Model Context Protocol (MCP). One was built recently and two are older. She plans to keep a table of which server speaks which protocol version, and perhaps a separate client for the old ones.

That table is unnecessary with the Python client from the "Build an MCP client" tutorial, which requires Python MCP SDK 2.4.0 or higher. When it connects, it uses the newest MCP protocol version that both the client and the server support. For older servers it falls back to the `2025-11-25` handshake, the opening exchange that sets up the connection.

Ingrid launches each server the same way, by passing its start command:

```bash
uv run client.py node /path/to/build/index.js
```

Nothing in the command names a protocol version.